**`SpareProcess.claimed`**

`claimed` is a promise on `SpareProcess`, the alpha handle for an unbound Claude Code process that `prewarm()` returns in TypeScript Agent SDK v0.3.282 or later. Once Claude Code accepts the claim, it resolves with `{ cwd, sessionId, parkedMs?, sdkMcpSettled }`. It rejects when Claude Code refuses the claim, when the process exited or was closed first, or when the session is running without the `model` or `maxThinkingTokens` you requested.

```typescript
readonly claimed: Promise<{ cwd: string; sessionId: string; parkedMs?: number; sdkMcpSettled: boolean }>;
```